The Benchling connector in Claude needs no additional setup beyond connecting Claude to it and authenticating with Benchling login credentials. This applies to Benchling customers who meet the access criteria: Benchling AI (Deep Research) enabled in the tenant, API access (V3 APIs, including the AI Agents endpoint), and Benchling remote MCP enabled for the tenant.